**Q: If I can't touch earlier messages with Claude Fable 5.2, how am I supposed to trim context or update instructions mid-chat?**

Keep the transcript append-only, meaning new messages are added and old ones are never edited or removed. On Claude Fable 5.2, replaying edited history with thinking blocks causes the 400 `Invalid signature in thinking block`. The Claude API has replacements for the edits you would have made:

- **New instructions or tools:** add a mid-conversation `role: "system"` message or a tool-change message.
- **Short-lived nudges:** use turn-scoped `clear_at` reminders, and never delete them from the history.
- **Trimming context:** use server-side context editing.
- **Condensing a long conversation:** use summary-only compaction.

The same approach applies to the other models that return this error, including Claude Mythos 5.2, Claude Opus 5.6 and Claude Sonnet 5.6.